**Is Claude's MCP server quickstart the right place to start?**

Build an MCP server when you want Claude to be able to call functions that you write. Such a server is a program offering tools to Claude, and Claude's users see it as a connector. Anthropic's quickstart "Build your first MCP server for Claude" is one way in, and these questions show whether it fits.

*Have you built an MCP server before?* The quickstart is aimed at developers who haven't, and who want to watch every piece work before they take on authentication, hosting and real tools. If you already have a server, the guides "Build an MCP server for Claude" (what Claude's client supports) and "Test your connector" (trying a running server in Claude) suit you better. To package skills and an existing connector without writing a server, use "Build your first plugin".

*Is a small local result enough for now?* You end up with roughly 50 lines of JavaScript and no build step. The server has a single tool, `roll_dice`, runs on your own machine, and connects to Claude Code, Anthropic's command-line coding tool.

*Can your tool work without a session?* The server uses Streamable HTTP, in which every POST to `/mcp` is one MCP request, and it remembers nothing between requests. In the MCP TypeScript SDK, used from JavaScript, this line turns sessions off:

```js
const transport = new StreamableHTTPServerTransport({ sessionIdGenerator: undefined });
```

Statelessness is the simplest shape and is sufficient for tools like `roll_dice`.

*Do you have the equipment?* You need Node.js 18 or newer (`node --version` tells you; version 22 was used for verification), the npm that comes with it, two terminal windows, and Claude Code signed in, since `claude -p` won't send a prompt without an account.